Fourteen tools are named in one Claude marketplace listing about software and AI contract costs. Six begin with `list_`: `list_supplier_products`, `list_price_benchmarks`, `list_contracts`, `list_expert_insights`, `list_market_insights` and `list_redundant_spend`. Five begin with `get_`: `get_supplier_intelligence`, `get_negotiation_playbook`, `get_server_status`, `get_price_benchmark` and `get_redundant_spend`. The remaining three are `run_price_benchmark`, `query_contract_documents` and `create_manual_benchmark_request`. Together they make up the full tool set of Tropic.